**Effective ceiling for connector tools (Claude Enterprise)**

A member's effective ceiling is the result of combining their custom role grants with the organization-wide tool policy for one connector tool. On Claude Enterprise plans it limits the member's personal per-tool approval menu. At "Always allow," the menu offers "Always allow," "Needs approval," "Blocked," and "Always ask" if that option is available. At "Always ask," the choices shrink to "Needs approval" and "Blocked." At "Blocked," the tool is grayed out. Role grants feed into the ceiling for members whose role is "Custom."